**`claude-opus-5-6`: keep existing prompts**

`claude-opus-5-6` is Claude Opus 5.6, and moving to it involves little prompt work by design. Prompts that run on Claude Opus 5.5 should be kept. A change is warranted only where the application actually shows a behavior described in the Claude Opus 5.6 prompting guide. Prompts written for a model earlier than Claude Opus 5.5 take one step beforehand: read the Claude Opus 5.5 prompting guide.